# Worked example: where does Default land in Claude Code?

Suppose a member's account-type default model is Opus 5.6, and the member picks the Default option in Claude Code's `/model` picker. The result depends on the managed settings.

**Which list counts?** If the applied managed settings define the `availableModels` allowlist, it is the only list used, unless a host platform replaces it. Only in its absence are the lists from user, project and local settings concatenated and deduplicated. Before v2.1.175, lower-precedence entries merged into the managed list.

**Case 1: an enforced list without Opus.**

```json
{
  "availableModels": ["sonnet", "haiku"],
  "enforceAvailableModels": true
}
```

`enforceAvailableModels: true` extends a non-empty list to Default, and the two keys ship together in the highest-ranked managed source. Claude apps gateway sessions follow their own procedure. Opus 5.6 is excluded, so Default becomes the first listed model the member can use.

**Case 2: the enforced list is `["haiku", "claude-opus-5-5"]`.** Default becomes Opus 5.5 even though Haiku comes first, because an excluded Opus 5.6 or Sonnet 5.6 default switches to version 5.5 when the list permits it.

**Case 3: the member can use nothing on the list.** Under default prefix matching, Default can then run a model outside it. Always include one model that every member can use.

**Case 4: no enforcement, but `deniedModels` or `availableModelsMatch` (v2.1.283 or later) blocks Opus 5.6.** Claude Code steps down in order: an unblocked Opus version, a permitted lower-cost model (Sonnet before Haiku), then the first `availableModels` entry naming a permitted model. With no match, the session refuses to start and reports which key to fix.